There are 80+ methods in `IZoomVideoSDKDelegate`, and a delegate class written for the Zoom Video SDK for Windows must implement every one of them. Methods that the application never uses still require an empty body, such as these:

```cpp
void onSessionLeave() override {}
void onError(ZoomVideoSDKErrors, int) override {}
```

Leaving pure virtual methods unimplemented is the cause that the Build Errors Guide in the Zoom plugin gives for `error C2259`, whose text reads "cannot instantiate abstract class".